**How do I attach the EFS user profile to API calls?**

*Our workspace has Enterprise Frontier Safeguards on and our whole-application profile is approved. My understanding was that this is a one-time setup and requests need no changes. Correct?*

Not quite, because each request has to carry the profile's ID. On the whole-application path of Enterprise Frontier Safeguards (EFS) on Claude Platform, put the ID in the `anthropic-user-profile-id` header on every request, and send those requests through the workspace that has EFS on:

```
anthropic-user-profile-id: <your user profile ID>
```

Replace the placeholder with the ID of the user profile that is approved for your whole application. The same ID goes on requests for all of your customers.